An event planner named Leila keeps one Claude Desktop project for venues and another for catering. Each time a venue changes, she copies the news from the first project and pastes it into the second by hand. She asks her company's administrator whether Claude could carry the update across.

The setting to ask for is `projectMessagingEnabled`, which Claude Desktop v20.24353.0 (2027-01-05) added for third-party (3P) deployments. It is off by default, and it depends on a second setting: the administrator has to turn on `projectCoordinatorEnabled` as well. With both on, Claude can send messages between a user's own projects.

Leila keeps the final say, because Claude can send the messages only after she allows it. The feature concerns her own projects, such as the venue and catering pair.